**Q: I've been avoiding the voice feature in Claude Code because I assume all that transcription eats into my limits. How much does it use up?**

None of them. When Claude Code voice dictation converts your speech to text, the transcription consumes no Claude messages and no tokens, and it is not counted toward the limits that the `/usage` command displays.

This covers the transcription step, in which audio is streamed to Anthropic's servers and returned as text in the prompt input. You can enable dictation with `/voice`, provided you are authenticated with a Claude.ai account and have a local microphone.